**Search turned up 60 lines of header code in our service. Which of those does the `anthropic` Python 1.x upgrade force me to touch?**

Usually very few. Look for two patterns and leave the rest alone.

The first is one header name spelled in two casings where the code relied on both lines being sent. Names now match case-insensitively, so the later entry wins; send one comma-joined value instead. The second is a `bytes` header value, which now raises; call `.decode()` on it.

```python
# Before
extra_headers = {"X-Label": "a", "x-label": "b", "X-Job": job_id_bytes}

# After
extra_headers = {"X-Label": "a,b", "X-Job": job_id_bytes.decode()}
```

The first edit is a judgement call, because you have to know whether both values were intended. The second is a plain breaking change.